When a Claude API call that removes a service account from a workspace comes back with HTTP 403, the response body's `error.details.error_code` field is the place to look for a specific code. The value that this call can report there with a 403 is `sandbox_egress_restricted`. Error handling should also allow for the general HTTP errors that every method can return. The call in question is the beta organization endpoint Delete Service Account Workspace Member.